**Q: CI job, nobody watching. How do I make Claude Code reject unapproved tools instead of waiting on a prompt?**

Run it in the `dontAsk` permission mode, which is best for locked-down CI and scripts. In this mode Claude Code runs file reads inside your working directories and any tools you pre-approved, and it denies anything that would otherwise prompt.

```bash
claude -p "run the test suite" --permission-mode dontAsk --allowedTools "Bash(npm test)" "Read"
```

Here `--allowedTools` lists the pre-approved tools. One exception matters for a locked-down setup: a mod you installed can still approve some of the calls that `dontAsk` would deny. Also, cloud sessions ignore `dontAsk` when it comes from settings files.